Before her weekly review, a quality manager for a telehealth support team asks whether the Claude connection for their customer-facing AI agents includes anything about the limits and checks placed on those agents. The team uses Lorikeet, a concierge platform for complex and regulated businesses. The Lorikeet plugin in the Claude marketplace on claude.com lists four tools on this topic:

```
list_guardrails
list_agent_guardrails
get_guardrail
list_message_checks
```

Three of them refer to guardrails. The plugin names `list_guardrails` and `list_agent_guardrails` as two separate tools, and adds `get_guardrail` in the singular. The fourth, `list_message_checks`, refers to message checks and is the only listed tool with that term in its name. The manager writes down the exact spellings, since the listing supplies the tool names and no further description of them.